**My agent uses async tools and hit threshold compaction while a call was still running. Is everything before the compaction block now irrelevant to the prefix check?**

Mostly, with an exception that applies to you. The prefix check compares the content before each thinking block on models with preserved thinking, such as Claude Opus 5.6. Once compaction at a token threshold produces a compaction block, the API compares only `system`, `tools`, and the messages from that block on. With async tools, it also compares each tool call that was still running at that block, along with that call's last result before the block. Keep those calls and results unchanged, and keep `system` and `tools` as they were.